**Matching intended reach to the setup route**

How widely Claude should use a new credential in Slack decides where an admin starts. If it belongs in exactly one workspace or channel, begin on that place's page in Claude Tag settings. If several channels need it, add it through the **Claude's connectors** tab and restrict it afterward on the connector's page. If it must stay inactive everywhere until its places are picked, put it in a new bundle. Each route avoids leaving a first credential on for every workspace and channel.